**Reading a 403 from a service account removal**

When `DELETE /v1/organizations/workspaces/{workspace_id}/service_accounts/{service_account_id}` fails, the Claude API may be returning one of the general HTTP errors possible on any method, or a specific error code defined for this endpoint. The field to inspect in the response body is `error.details.error_code`. For Delete Service Account Workspace Member, the specific code is paired with HTTP status 403 and has the value `sandbox_egress_restricted`.